**Q: My team loves skills and wants to build our entire Claude Code setup out of them. Do we have to pick one approach, and is all-skills reasonable?**

You don't have to pick one. Claude Code's customization features can be used at the same time, and combining them works better than forcing everything into skills when another option fits. A typical setup might include:

- CLAUDE.md for always-on project standards
- Skills for task-specific expertise that loads on demand
- Hooks for automated operations triggered by events
- Subagents as isolated execution contexts for delegated work
- MCP servers for external tools and integrations

Keep skills for knowledge that Claude should apply automatically when the topic is relevant, and let the other four features handle their own specialties.